Learners who want to test what they know about the Model Context Protocol (MCP), and who would like a badge for finishing, can get both from one Claude Academy course. After the lessons on sampling, notifications, roots and transports, it finishes with a quiz named "Assessment on MCP concepts", and a completion badge is on offer. That course is "Model Context Protocol: Advanced Topics".